Can a Claude Enterprise organization pause Anthropic's Compliance API for a week and collect that week's transcript content afterward? For one kind of data the answer is a firm no: the content isn't captured during the pause, capture restarts only from the time the API is back on, and nothing restores the missing part. The data in question is local session transcripts.